`APITimeoutError` in the Claude Python SDK catches a client timeout, meaning the SDK stopped waiting. `APIConnectionError` is wider: it handles every connection failure before a response arrives, client timeouts included. `APIError` is wider still, covering those failures, error responses, and stream error events, but not a dropped stream. `httpx2.TransportError` is what to catch when a connection drops or stalls mid-stream. It comes from `httpx2`, the SDK's HTTP library.